**We'd like to define our research agent once, keep versions of it and reuse it across projects. Does Claude Managed Agents have anything for that?**

Yes, that is the purpose of the Agents API. It defines reusable, versioned agent configurations for Claude Managed Agents, and it is part of the Claude API at `https://api.anthropic.com`. Its endpoints are:

```
POST /v1/agents
GET  /v1/agents
```

The Agents API is in beta, and beta features are accessed with beta headers. Its job is the agent's configuration. Running a stateful agent session in a managed cloud sandbox is done through the Sessions API, and sandbox templates come from the Environments API, both of which are also in beta.